An accessibility consultant wants one test of his Claude Code plugin to let Claude search files, keep it from handing work to another agent, and give it a standing instruction about tone. So far he has pasted all of this into the prompt.

Cases for `claude plugin eval` (Claude Code v2.1.269 or later) have fields for each wish. `allowed_tools`, default `[]`, lists the tools the case wants. `disallowed_tools` takes exact built-in tool names to remove from the case. `append_system_prompt` adds text to the end of the child session's system prompt.

```markdown
---
allowed_tools: [Read, Glob, Grep, Skill]
disallowed_tools: [Agent, TaskStop]
append_system_prompt: Answer in plain language for non-specialists.
---
Explain when an image needs alt text.
```

Listing a tool in `allowed_tools` can't grant anything beyond the read-only set. Those tools need the `--allow-tools` flag on that run.